A team that wants to pull its Claude Platform usage and spending figures programmatically, sliced by dimensions and narrowed by filters, has a dedicated set of endpoints available. Two constraints shape the integration: a beta header is involved, and both the date range and the time buckets (reporting intervals) of a query are limited. These usage and cost endpoints make up the Usage and Cost Analytics API.